Kwame administers his marketing agency's Claude Team plan. Several account managers have asked him to let them handle quick questions and file-based work in the same conversation, and he needs to find the switch that does it.

The feature they want is Unified Claude, which brings chat and Claude Cowork together in one conversation and is generally available on Team plans. In the admin interface its setting carries a different label: "Chat and Cowork unified". Kwame, as an admin, opens Organization settings, goes to Capabilities, and turns that setting on. After that, members of his organization start conversations as a chat instead of choosing between chat and Claude Cowork. If he did nothing, the setting would still turn on by default on December 1, 2026, unless an admin chose "Keep disabled" before that date.